Two numbers in a pull request puzzle a junior programmer reviewing his team's Zoom app: package.json says `^0.16.26`, while the startup code says `'0.16'`. He suspects a typo and nearly changes the second to match the first. The Zoom plugin's zoom-apps-sdk migration guide (GitHub repository anthropics/knowledge-work-plugins) shows that the two numbers describe different things.

The `version` parameter in the Zoom Apps SDK's `zoomSdk.config()` call states which SDK API version the app expects. It is not the version of the `@zoom/appssdk` NPM package:

```javascript
await zoomSdk.config({
  capabilities: [...],
  version: '0.16'  // API version, not NPM package version
});
```

According to the guide, declaring this value helps Zoom maintain backward compatibility, and apps should use the latest supported version. The programmer leaves `'0.16'` as it is, since it was never meant to mirror the package number.